**Decision guide: does a graphics job fit SVG Logo & Icon Maker?**

SVG Logo & Icon Maker is a plugin offered in the Claude marketplace on claude.com. It works with SVG, a format that describes an image as code, and one of its components is named svg-export. The questions below match a job against what the marketplace listing describes.

**Which file format is wanted at the end?** The plugin delivers PNG, PDF or EPS. Those same three formats define when svg-export applies: it is meant for an SVG that has to become one of them.

**What kind of graphic is it?** The plugin's headline description names four kinds: logo, icon, badge and label. The description of svg-export gives a longer set of examples, adding sticker, sign and diagram to those four.

**Has the work started yet?** The listing says to use svg-export before drawing or converting the SVG. It covers both a graphic that is about to be drawn and an SVG that is about to be converted.

**Did an earlier export go wrong?** An exported SVG that came out black is also a listed occasion for svg-export.

**Is anything else in the package?** The plugin has one other component, Pagespool for Inkscape, and the listing states that it connects to api.pagespool.com. Pagespool for Inkscape and svg-export are the two items shown as included.